**Why label failures when the score is already zero?**

*New to evals. My Claude app's eval has a score column, and failures get 0. A reviewer asked me to "classify" them. What does that add?*

The score column can't tell you why a zero happened, and different causes call for different handling. Attach a failure class to every failed attempt, drawn from these four:

- **Refusal**: the model declined the request.
- **Harness-or-serving error**: the eval code or the serving side broke.
- **Timeout**: the case hit its time ceiling.
- **Genuine failure**: the app produced an output that was graded as wrong.

Without the label, a broken harness and a bad answer look identical. Record the class with the attempt itself.